Rust Analyzer LSP is a plugin listed in the Claude plugin marketplace. It integrates rust-analyzer, the official Rust language server, with Claude Code. Through that integration, Claude Code gets code intelligence and analysis for Rust projects. The marketplace listing sums the plugin up in one line: "Rust language server for code intelligence and analysis".